Yuki, a data analyst, has just been handed a colleague's project folder. Nothing runs because the required packages are missing, and she doesn't know which installation commands this project expects.

She can ask Claude Code to install the dependencies. According to Claude Academy's course on Claude with Google Cloud's Vertex AI, Claude Code has no dedicated "Install Dependencies" tool, and it reaches the result by combining generic tools in two steps. First it reads the project files to understand the configuration. Then it uses `bash`, its tool for running commands, to run the appropriate installation commands.

This is how an agent operates: it receives a goal and a set of general tools, and it works out how to combine them. Because Claude Code looks at the configuration before running anything, Yuki gives it the goal rather than the exact commands.